Every request that carries the customer's user profile ID has to be stopped by the platform itself at the very start of deleting an Enterprise Frontier Safeguards (EFS) customer's profile on Claude Platform. A later step in the procedure also ends requests, but it doesn't always do so at once, and it can't be reversed. That later step is archiving the workspaces linked to the user profile.